Sam administers a Linux host and wants Claude to stop there after an hour with nobody connected. For Claude Desktop SSH remote sessions, the time limit for no connection does this for every SSH user, given Claude Desktop 6.6395.0 or later on each device. Sam tells users first, because remote servers already unconnected for longer than the limit stop within two minutes and their running turns are lost. Then Sam runs this as root:

```bash
install -d -m 0755 -o root -g root /etc/claude-desktop-ssh &&
rm -f /etc/claude-desktop-ssh/settings.json.new &&
printf '%s\n' '{"unattendedLimitMinutes": 60}' > /etc/claude-desktop-ssh/settings.json.new &&
chown root:root /etc/claude-desktop-ssh/settings.json.new &&
chmod 0644 /etc/claude-desktop-ssh/settings.json.new &&
mv -fT /etc/claude-desktop-ssh/settings.json.new /etc/claude-desktop-ssh/settings.json
```

An adapted version must keep the `rm -f` line and the `-T` option. If another account owns `/etc/claude-desktop-ssh` or has been able to write to it, Sam replaces the whole folder instead of running these commands.